**Memory version ownership and retention (Claude API, beta)**

Memory versions, the entries that record each change in a memory's history, belong to the memory store in the Claude API's beta memory stores. They stay in place after the memory itself is deleted. Each version is retained for at least the version retention period, counted from when that version was written. One exception applies: the retention guarantee does not hold if the memory store itself is deleted.